"Coding Assistant" is the name of the agent built in the Claude Managed Agents (beta) quickstart. In the Python SDK it comes from `client.beta.agents.create`, called on a client made with `Anthropic()`. The call sets the model to `claude-opus-5-6`, supplies a system prompt and lists the tools. The returned object exposes `id` and `version`.

```python
from anthropic import Anthropic

client = Anthropic()

agent = client.beta.agents.create(
    name="Coding Assistant",
    model="claude-opus-5-6",
    system="You are a helpful coding assistant. Write clean, well-documented code.",
    tools=[
        {
            "type": "agent_toolset_20260401",
            "configs": [
                {"name": "web_search", "enabled": False},
                {"name": "web_fetch", "enabled": False},
            ],
        },
    ],
)

print(f"Agent ID: {agent.id}, version: {agent.version}")
```